**I heard Design and Slides left beta in Claude Desktop, so I assumed they'd just show up for our users. They haven't. Bug?**

No, that's expected. For third-party (3P) deployments, Claude Desktop v19.28495.1 (2026-12-15) moved Design and Slides from beta to generally available, but it didn't switch them on. They stay off until you enable them.

Turn on `artifactsEnabled`, and together with it `artifactsDesignEnabled`, `artifactsSlidesEnabled`, or both. For Slides only, for example, you need `artifactsEnabled` plus `artifactsSlidesEnabled`. Neither feature key is enough without `artifactsEnabled`.